A piano-practice coach written in Python needs two calls to Claude: one that readies the long instructions before students log in, and one that answers them. Its author is unsure which arguments should match.

In prompt cache pre-warming with the Claude Python SDK, both `client.messages.create` calls pass the same model and the same `SYSTEM_PROMPT`, a list holding one text block marked with `cache_control`. Only `max_tokens` (0 versus 1024) and the user message (`"warmup"` versus the student's text) differ.

```python
client = anthropic.Anthropic()

SYSTEM_PROMPT = [
    {
        "type": "text",
        "text": "You are a piano practice coach...",
        "cache_control": {"type": "ephemeral"},
    }
]


def prewarm_cache() -> None:
    client.messages.create(
        model="claude-opus-5-6",
        max_tokens=0,
        system=SYSTEM_PROMPT,
        messages=[{"role": "user", "content": "warmup"}],
    )


def respond(user_message: str) -> anthropic.types.Message:
    return client.messages.create(
        model="claude-opus-5-6",
        max_tokens=1024,
        system=SYSTEM_PROMPT,
        messages=[{"role": "user", "content": user_message}],
    )
```

The marker sits on the shared system block. On the placeholder message, it would key the entry to `"warmup"`, and real requests would miss it.